**Timeline: coding-agent runs on Anthropic's 370-task benchmark, August to October 2026**

Anthropic's internal agentic-coding benchmark grades 370 repository tasks with each repository's own tests. Its results were collected over several months. Costs are in USD per attempt, and a "pairing" means an executor model that does the task and consults an advisor model.

**August 24 to 25.** A Claude Opus 5 executor worked with a pre-release snapshot of Claude Fable 5.1 as advisor, consulting it about twice per attempt. At $6.21, it was the most accurate configuration measured at the time. The executor spent $1.26 less than Claude Opus 5 alone at its default effort, which offset about half of the $2.47 spent on consultations.

**September 19 to 20.** Claude Opus 5.5 ran alone and solved 86.6% of attempts at its default, `medium`, for $0.84. On the same dates it ran at `high` with the released Claude Fable 5.1 advising, five attempts per task; one task failed its setup check, leaving 1,845 attempts scored. The pairing finished 3.5 points above `medium` at about 3.5 times the cost. It asked for 1.39 consultations per attempt and got 1.35. Anthropic re-ran the 279 attempts in which the advisor was turned away under load and kept those whose consults timed out.

**September 24.** Claude Sonnet 5.5, with no advisor and at its default `high`, scored 77.8% for $0.33. That was about 9 points under Claude Opus 5.5's default result at about two fifths of the cost. None of its attempts was cut off by the 128,000-token output cap.

**October 7.** The released Claude Fable 5.1 ran alone at `high`, its default, with one attempt per task. It solved 317 of 370 tasks, or 85.7%.